Two markings tell a user which tools can alter a Subtotal account from Claude. "Write" actions are the tools that change the account, and "destructive" is the label given to those that remove or overwrite something. This labeling is described in the Claude marketplace listing for Subtotal: For Brands, the plugin that both answers questions about shared retail purchases and manages account items such as webhooks and product groups.